**Retrieving a file's content with a gcloud access token**

An access token printed by gcloud can authorize a file download when it is placed after `Bearer` in the `Authorization` header. The project and the workspace ID are written into the URL path:

```bash
curl https://claude.googleapis.com/v1/projects/$ANTHROPIC_GOOGLE_CLOUD_PROJECT/locations/global/workspaces/$ANTHROPIC_GOOGLE_CLOUD_WORKSPACE_ID/invoke/v1/files/$FILE_ID/content \
    -H 'anthropic-version: 2026-10-21' \
    -H "Authorization: Bearer $(gcloud auth application-default print-access-token)"
```

That curl command is how the Download File endpoint is called on Google Cloud (Anthropic managed). Files must have been generated by a tool to be downloadable.